`allowed_roots`, spelled `allowedRoots` or `AllowedRoots` in other SDK languages, widens the area that file tools can reach in a self-hosted Claude Managed Agents sandbox. `AgentToolContext` keeps `read`, `write`, `edit`, `glob` and `grep` inside the working directory plus the directories on this list. The confinement is a guardrail for those five tools only and places no limit on `bash`. Listing directories here is the replacement for the old `unrestricted_paths` option, which now raises when passed.